Dmitri's team writes SQL by hand and tests with a particular tool. As lead, he wants a newly generated service to use those choices instead of leaving them open.

The well-structured REST API prompt example in Anthropic's guide "Scaling agentic coding across your organization" states its tech stack to Claude Code item by item:

- Runtime: Node.js v18+ with Express.js
- Database: PostgreSQL with raw SQL queries (no ORM)
- Authentication: JWT tokens with refresh token support
- Validation: input validation and sanitization
- Testing: Jest with supertest for API testing
- Security: rate limiting, bcrypt password hashing, CORS
- Documentation: an OpenAPI/Swagger specification

The database line also names what is excluded, through the words "no ORM". Dmitri can write his own list in this form, with one labeled line for each choice his team has made.